**My Compliance API Activity Feed loop quits whenever a page is shorter than `limit`, like I've done with other APIs. Now I seem to be missing records. What should the loop check?**

Check `has_more`. A page can hold fewer than `limit` activities while `has_more` is still `true`, so stop only when it is `false`.

To advance, send the response's `last_id` as `after_id`, which returns the next page of older entries:

```bash
curl --fail-with-body -sS -G \
  "https://api.anthropic.com/v1/compliance/activities" \
  -H "x-api-key: $ANTHROPIC_COMPLIANCE_ACCESS_KEY" \
  -H "anthropic-version: 2026-10-21" \
  --data-urlencode "limit=2" \
  --data-urlencode "after_id=$LAST_ID"
```

Here `LAST_ID` holds the previous response's `last_id`. Going back to the previous page means sending `first_id` as `before_id`. Each request may set only one of the two.